Moving a different model to the top of the Claude Desktop model list overrode what most users had picked before, for new tasks and Code sessions, starting with v20.12914.0 (2026-12-31). A project or Code folder that has its own pick kept it. The edit also arrived in running apps with no restart, except when it came together with another setting change that requires one. The list is the `inferenceModels` key.